**What lowering effort changes about Claude's thinking**

*I understood effort as only shortening the reasoning. Does it do anything else?*

It works on frequency too. At a lower effort level, Claude thinks on fewer occasions and spends less time when it does think. Since the Claude API bills thinking tokens as output tokens, both effects reduce spend. The risk is quality: difficult tasks can come out worse at lower effort. Run a set of your own prompts, hard ones included, at each level you are considering, then compare the answers along with `usage.output_tokens_details.thinking_tokens`, which reports how much of the billed output went to thinking.